"AI Fluency for students", a Claude Academy course, uses its final quiz to revisit the main themes of the course. The questions return to the 4D Framework, to using AI as a learning partner, to using AI in career planning, and to what it means to be the human in the loop. A learner preparing for the quiz can treat those subjects as the list of material to review.